An upload of a new plugin version to the Claude Enterprise Plugins API can end partway: the version is saved, yet the registration step is left unfinished. A pipeline should handle this outcome separately from other server errors, which leave open whether anything was stored at all. The create-version request reports it with status `503` and the error code `registration_pending`.